**Q: I assumed the session cost that Claude Desktop hands to our status line script comes from our gateway or provider. Does it? And does it work for people coding on a remote machine over SSH?**

The number is calculated locally. Claude Desktop on third-party (3P) adds up its own sum for the session on the user's device and passes it to the status line program as `cost.total_cost_usd`. The status line is the line of your organization's text above the message box, set with the `sessionStatusLine` key on version 4.4212.0 or later.

The sum covers sessions in the Claude tab and the Code tab, and Code sessions over SSH are included. It's sent only while `inferenceModelPricingEnabled` is on and the session has an estimate. When no status line is set, the built-in "Session cost (estimate)" line above the message box displays this same sum.